A junior administrator at a publishing house has a `.mobileconfig` file exported from Claude Desktop. She starts writing a script to copy the settings into the right folder on every Mac, and she is puzzled that her management console asks her to choose "computer level" or "user level".

The script isn't needed. A Claude Desktop `.mobileconfig` profile delivered by MDM (device management software) lands in the macOS Managed Preferences locations automatically. The console's question decides what kind of profile it becomes. Installed for the whole computer, it is a machine profile, read from `/Library/Managed Preferences/com.anthropic.claudefordesktop.plist`. Installed for one user account, it is a user profile, read from `/Library/Managed Preferences/<user>/com.anthropic.claudefordesktop.plist`. Some MDMs call these computer level and user level. She picks computer level, since each Mac should have one machine profile with the complete configuration.